**`cost_type` and `token_type` sit outside the five-dimension limit**

`cost_type` and `token_type` are values for `group_by[]` that exist solely on `GET /v1/organizations/analytics/cost`; the usage endpoint doesn't have them. Grouping by `cost_type` turns a row into one row per cost type. Grouping by `token_type` divides token cost into one row per token type. Claude Platform's beta Usage and Cost Analytics API normally allows five dimensions in `group_by[]`, but neither of these counts toward that five.